One marker is enough for an agent that sends the same tool list and the same instructions on every Claude API call. Placing `cache_control` on the final block of `system` stores the tools and the system prompt together. This works because prompt caching matches a prefix of the rendered prompt, and the tools sit at the very front of that prefix. The position of each part is fixed by the render order, `tools` -> `system` -> `messages`.